**Choosing how a model reasons before it answers**

A tutoring company routes math questions to several Claude models. Its developer, Anders, wants a fixed reasoning allowance on some routes, the model's own judgment on others, and no reasoning on quick replies. He has been finding out what works by trial and error.

The Claude Models API (`GET /v1/models`) lists the accepted thinking types under `capabilities.thinking.types`, each with a `supported` boolean:

- `adaptive` lets the model decide whether and how much to think.
- `enabled` is extended thinking with a caller-set `budget_tokens`.
- `disabled` turns thinking off.
- `between_tools` turns thinking off too, and any short progress updates the model writes between tool calls come back as thinking blocks.

Anders checks `enabled` for the fixed allowance, `adaptive` for the model's judgment and `disabled` for quick replies. Requests sending `disabled` or `between_tools` can still be rejected for other reasons.